Mei maintains an internal admin script for a logistics company. Whenever someone edits one setting of the company's span export, the script rebuilds and resends the whole configuration, because she fears that anything left out will be wiped.

The Claude API's Update a Telemetry Destination endpoint, `POST /v1/organizations/telemetry_destinations/{destination_id}`, accepts partial changes. A telemetry destination is the OTLP/HTTP endpoint that receives an organization's spans, along with its settings. The body fields are `display_name`, `endpoint_url`, `headers`, `state`, `traces` and `workspaces`. A request must send at least one of them, and omitted fields keep their stored values. A rename therefore needs only this body:

```json
{"display_name": "Logistics traces"}
```

There is one exception for Mei's script to handle. When the endpoint's hostname or port changes, the registered headers are removed, even though the request omitted `headers`.